Testing a Zoom chatbot and running it live call for two separate identifiers, labeled Development and Production respectively. Both look like `v1abc123xyz@xmpp.zoom.us`, and only apps using the Chatbot API need them. They do not appear until Chatbot has been switched on in the app's Features tab; after that, expanding Chatbot and scrolling to Bot Credentials reveals them. The setup guide in the Zoom plugin's team-chat skill (Anthropic's knowledge-work-plugins repository) calls this identifier the Bot JID.